Employees at an architecture firm ask Claude in shared Slack channels to pull things from their own connected tools, and the Owner would like each person to look over the result before the channel sees it. In Claude Tag, which runs Claude in Slack, this lives on the **Personal connectors** tab under **Claude's access** at `claude.ai/admin-settings/claude-tag`. On the Enterprise plan, a setting there decides whether Claude holds every result of a member's connector task for that member's review before posting it. The same tab holds the topics an Owner adds to the sensitive-content check.

He had hoped to try the review step in one channel first, but that isn't how these settings work. They apply to the whole organization rather than per scope, so they cannot differ by channel or workspace.